A tester on a pet-supply site asks what stops the agent from adding an item to the cart using a product id it never looked up, perhaps one it invented or picked up from planted text.

The reference agents in anthropics/commerce-agents gate writes on provenance, a session's record of the ids it has actually read. A cart write accepts only ids in `ShoppingSessionState.seen_products`, which the session's catalog and order reads fill; `check_provenance` and `remember_order_items` in `shopping_agent/gates.py` implement this. There is one allowance: update and remove also accept a line already in the cart. The merchant side follows the same idea in `merchant_agent/gates.py`. Staging accepts only ids in `seen_listings` and `read_listings`, and apply and discard accept only ids in `seen_changes`. The commerce-merchant-operations skill of the commerce-builder plugin covers merchant staging further.